**Design note: event builders for a Claude Managed Agents integration**

Our Python service builds two structured events for Claude Managed Agents sessions (beta, header `managed-agents-2026-04-01`). Each builder returns a plain dictionary in the shape that the API defines.

```python
def outcome(description, rubric, max_iterations=3):
    return {
        "type": "user.define_outcome",
        "description": description,
        "rubric": rubric,
        "max_iterations": max_iterations,
    }

def tool_result(tool_use_id, text, is_error=False):
    return {
        "type": "user.custom_tool_result",
        "custom_tool_use_id": tool_use_id,
        "content": [{"type": "text", "text": text}],
        "is_error": is_error,
    }
```

**Outcome builder.** A `user.define_outcome` event pairs a `description` with a `rubric` and an iteration limit. We give `rubric` no default value, because the API requires one. Callers choose between `{"type": "text", "content": ...}` for a rubric written inline and `{"type": "file", "file_id": ...}` for one held in a file.

Our default of 3 for `max_iterations` mirrors the platform's own. Callers must stay at or below 20, the platform's ceiling. A typical call is `outcome("Build a DCF model for Costco in .xlsx", {"type": "file", "file_id": "file_01..."}, 5)`.

**Tracking.** The platform echoes the outcome event and attaches `outcome_id` and `processed_at` to it. We read both from the echo and store them beside our job record.

**Tool result builder.** A custom tool's output reaches the session as `user.custom_tool_result`, made up of `custom_tool_use_id`, `content` and `is_error`. Calling `tool_result("sevt_abc123", "Result data")` yields a single text block with `is_error` set to false.